**Seeing failures as they happen**

Sofia, a QA engineer, is poking at a Claude Code mod named `first-mod`. Her routine is slow: trigger the behavior, quit the session, open a long log in an editor, and hunt for the few lines that concern her mod. She would rather see those lines at the moment she triggers them.

The Claude Code debug log is a file, so she can follow it while the session runs. In one terminal she starts Claude Code and chooses the log's path:

```bash
claude --debug-file ./mod-debug.log --plugin-dir ./first-mod
```

In another terminal she follows the file and filters for the mod's name:

```bash
tail -f ./mod-debug.log | grep first-mod
```

Lines that contain `first-mod`, such as the one reporting that it loaded, now show up in the second terminal as they are written. For a different mod, she swaps in that mod's name.